**When the SDK invokes a URL policy**

The URL policy of the beta browser toolset is a function that Anthropic's Python and TypeScript SDKs call in one case only: a `navigate` call whose target is a URL. The `navigate` values `"back"`, `"forward"` and `"reload"` skip it. So do links that Claude clicks, forms it submits, redirects, and requests that a page makes on its own. Those are visible only to your driver, the code that operates the browser, so any check on them has to be made outside the policy.